**Expense fraud case. What does the claude-for-legal investigation checklist cover?**

Expense fraud falls under the financial misconduct checklist in the internal-investigation skill of the employment-legal plugin, part of Anthropic's claude-for-legal repository. The documentary items are the subject's expense reports for the relevant period, approval records showing who approved the expenses or transactions, vendor or contractor contracts, invoices and payment records, and AP and GL entries in the financial system for relevant accounts. Email and messaging review extends to the subject, approvers and counterparties.

Interviews cover the subject, the approvers and, if accessible, counterparties or vendors. The checklist also lists system access audit logs for relevant accounts or systems, and prior audits or reviews covering the period. Upjohn warning documentation is the eleventh and last item.